**Q: A purge of one project's local data failed with "Couldn't delete" a while ago, and I've updated Claude Code since. Does manual cleanup still apply to me, and should I clear out those `~/.claude` folders completely?**

What counts is the version that ran the failed `claude purge`, not the one you have installed today. If that version was older than v2.1.339, the manual step applies even after your update.

Its scope is narrow. Delete only paths that appeared in that run's `Couldn't delete` list and are also inside `~/.claude/projects/`, `~/.claude/tasks/`, `~/.claude/debug/` or `~/.claude/file-history/`. Emptying the folders goes much further: removing all of `~/.claude/projects/` loses resume, continue and rewind for past sessions plus auto memory for every project.

On any version, also address each listed item and rerun the command, with the project's path added if you chose it from the interactive list.